**Whole-application EFS profile on Claude Platform on AWS**

*We run on Claude Platform on AWS. It has "Claude Platform" in the name, so I figured I could go ahead and create one user profile for our whole application for Enterprise Frontier Safeguards. Is that right?*

Hold off on creating it. The Enterprise Frontier Safeguards (EFS) path in which one user profile covers a whole application is for Claude Platform itself. Claude Platform on AWS counts as a cloud platform here, despite its name. On any cloud platform, that one included, ask your account team first, before you create any user profiles for EFS.